**Q: A stranger sent me a link to a Claude artifact. It comes through Claude, so it must be safe to open?**

Don't assume that. Open shared Claude artifacts only when they come from people you trust, and treat someone else's artifact the way you'd treat a file from an unknown sender. If the artifact arrived as an email invitation you didn't expect, you can report it. Sign in with the address the invitation was sent to, then click "Report this invitation" in the email. Reporting from that address declines the invitation and blocks further invitations from that person, who isn't notified.